**Interactive inputs in Claude**

Interactive inputs are options that a user can click or tap when Claude requests more information before it responds. They appear at the bottom of the chat in the Claude apps and can take the form of multiple choice questions, multi-select options or a ranking interface. During trip planning, for example, Claude might ask the user to select a budget range, choose interesting activities from a list, and rank priorities such as cost vs. comfort vs. location. Availability may vary with the type of question and the information available.